**A minimal Claude request in C#**

*Total beginner here. I installed the Anthropic C# SDK. What's the smallest program that sends Claude a message?*

Import two namespaces, create a client, describe the request in a `MessageCreateParams` object, and await `Messages.Create`:

```csharp
using Anthropic;
using Anthropic.Models.Messages;

AnthropicClient client = new();

MessageCreateParams parameters = new()
{
    MaxTokens = 1024,
    Messages = [new UserMessageParam { Content = "Hello, Claude" }],
    Model = Model.ClaudeOpus5_6,
};

var message = await client.Messages.Create(parameters);
```

This request sets `MaxTokens` to 1024, holds one user turn as a `UserMessageParam`, and selects the model with `Model.ClaudeOpus5_6`. The client created with `new()` picks up settings from environment variables such as `ANTHROPIC_API_KEY`. After the call, `message` holds the response from the Claude API.